A vineyard's frost-alert assistant was prototyped in Python and is now being rebuilt in TypeScript. The new developer needs the equivalent of the single call that let Claude use the weather function automatically.

That call starts the tool runner, a beta SDK feature that handles the loop of tool calls and results. Both SDKs place it under `beta.messages`, with the name spelled differently. In Python:

```python
runner = client.beta.messages.tool_runner(
    model="claude-opus-5-6",
    max_tokens=1024,
    tools=[get_weather],
    messages=[{"role": "user", "content": "What's the weather like in Paris?"}],
)
```

In TypeScript:

```typescript
const finalMessage = await client.beta.messages.toolRunner({
  model: "claude-opus-5-6",
  max_tokens: 1024,
  tools: [getWeatherTool],
  messages: [{ role: "user", content: "What's the weather like in Paris?" }]
});
```

The four parameters match. Tools made with the SDK helpers, `@beta_tool` in Python and `betaZodTool()` or `betaTool()` in TypeScript, go straight into `tools`.